Zero data retention (ZDR) eligibility does not extend to sessions in Claude Managed Agents (beta), with a single exception for self-hosted Managed Agents under Legacy ZDR. A session, meaning an agent instance within an environment, is a stateful resource. Its transcript persists until you delete it, so deletion is the action that ends a transcript's persistence.